**Questions and Answers: Attio, Claude and Meeting Follow-Up**

*What is the Attio integration?*
It is an entry in the Claude marketplace that lets users search, manage and update an Attio CRM, or customer relationship management system, from Claude. The listing carries an "Add to Claude" button for adding it.

*What does "meeting intelligence" mean in the Attio listing?*
The listing uses the phrase for three activities. Users can search their call recordings, access transcripts, and surface key insights.

*Can information from a conversation be recorded in Attio from Claude?*
According to the listing, it can. Notes from calls and from meetings can be logged through the integration.

*Does the integration deal with past and future activity as well?*
The listing claims both. For the past, it says users can track engagement history. For upcoming work, it says they can create follow-up tasks with deadlines.

*What reason does the listing give for doing this work in Claude?*
Its closing sentence reads: "Make Attio a seamless part of your AI workflow, so you can manage relationships and close deals faster without switching tools." The stated goal is therefore that a user can review a recording, log a note and set a follow-up task while staying in Claude. Faster deal closing is the listing's description of the intended benefit.